**I'm fairly new to this. My code reads session thread events from the Claude API's beta endpoints on Amazon Bedrock and only looks for `agent.tool_result`, since I figured built-in tool results always come from the agent side. Am I safe?**

No, that check can miss results. On the beta Amazon Bedrock endpoints, the result of a built-in tool call can be either a `user.tool_result` event or an `agent.tool_result` event, and your client should handle both types. The same rule covers listing a thread's events and streaming them:

```
GET /anthropic/v1/sessions/{session_id}/threads/{thread_id}/events
GET /anthropic/v1/sessions/{session_id}/threads/{thread_id}/stream
```

Add handling for `user.tool_result` next to your existing `agent.tool_result` handling, whichever of these two endpoints you call.